"mock call budget exceeded" is the reason Claude Code's `claude plugin eval` gives when a run makes a call past the budget shared by its `type: agent` mocks. That call aborts the run with score 0. The budget is four times the case's `max_turns`, so for a skill that makes many calls to agent mocks, raise that value in the case:

```yaml
max_turns: 20
```

With 20 turns the budget is 80 calls, up from 40 at the default of 10.